**Create a Memory endpoint (Amazon Bedrock, beta)**

Create a Memory is a beta endpoint of the Claude API on Amazon Bedrock. It adds a new memory to a memory store, where a memory is a text document kept at a path inside that store. The method is `POST` and the route carries the ID of the target store:

```
POST /anthropic/v1/memory_stores/{memory_store_id}/memories
```

With the Bedrock host included, and shell variables standing for the AWS region and the store ID, the full URL reads:

```
https://bedrock.$AWS_REGION.amazonaws.com/anthropic/v1/memory_stores/$MEMORY_STORE_ID/memories
```